Chat, phone, email, and text are four ways that a sales team's buyers can be reached, and one Claude Marketplace plugin listing names all four as the channels its AI agents use. Those agents are said to talk to buyers directly on each of them. The statement comes from Spara, which describes itself in that listing as the platform for agent-led growth.